Kwame wrote an alert that fires whenever his organization's Workspace rules change. Last night it warned that human review had been switched on everywhere, yet no Workspace looked any different. The payload it read was this part of an `org_workspace_policy_updated` activity from the Compliance API (`GET /v1/compliance/activities`):

```json
{
  "human_review": {
    "type": "optional",
    "default": "enabled"
  }
}
```

His alert misread `default`. When `human_review` has the type `optional`, a Workspace may have human review on or off, and the accompanying `default` is the Workspace Policy's default human review setting. It neither restricts nor changes any Workspace. Its possible values are `"disabled"`, `"enabled"` and `"unspecified"`.

To detect an actual requirement, Kwame should look at `type`: `required_enabled` means a Workspace that retains inference data must have human review on, and `required_disabled` means it must be off. `human_review` is included only when the organization is enabled for it.